`zra:write:team:admin`, `zra:update:team:admin` and `zra:delete:team:admin` are Zoom Revenue Accelerator OAuth scopes that each cover several Teams endpoints. The write scope is listed for Create Team and for granting additional access to the current team or to target teams. The update scope is listed for Update Team name and Move team to new parent. The delete scope is listed for Delete Team and for removing additional access from the current team or from target teams. These assignments come from the Zoom plugin's granular-scopes reference in Anthropic's knowledge-work-plugins repository.